The create-viz skill, found in the Data Analyst plugin of Anthropic's knowledge-work-plugins repository, tells Claude to recommend a chart type whenever the user hasn't specified one. The recommendation is based on the data and the question, and Claude explains it briefly. The skill's guide matches a trend over time with a line chart and a ranking with a horizontal bar chart. For a comparison across categories it recommends a bar chart, drawn horizontally if there are many categories.